**Reducing disruption when login changes for Claude users**

Employees may need help when their way of logging in changes, and authorized users need a route to get access. An organization can prepare for this by readying its IT team to support staff, by settling on a clear process for granting access to authorized users, and by choosing a time when the change will disrupt work the least. These three preparations are recommended before implementing single sign-on (SSO) for a Claude or Claude Console organization.